After a product redesign, a customer follows an old help page, looks for a menu that no longer exists, and writes in annoyed. Beatriz, the support operations manager, is tempted to leave the page alone for now, reasoning that some guidance must be better than none.

The `/kb-article` skill, from the customer-support plugin in Anthropic's knowledge-work-plugins repository, takes the opposite view in its knowledge base writing best practices: "Maintain aggressively — a wrong article is worse than no article."

On that principle, Beatriz should deal with the page promptly. The skill lists a product change that leaves steps needing a refresh as a reason to update an existing article. Its maintenance schedule also includes a quarterly accuracy audit of top-traffic articles and a monthly check that flags articles not updated in 6+ months.